Lighting cues for a touring theatre are drafted by `claude-fable-5`. The developer asked `claude-opus-5-6` to supply planning help, got a 400, and now wonders what else is allowed.

In the Claude API advisor tool (beta `advisor-tool-2026-03-01`), the executor is the request's `model` and the advisor is the tool's `model`. Five executors, `claude-opus-5-6`, `claude-opus-5-5`, `claude-opus-5`, `claude-fable-5` and `claude-mythos-5`, accept exactly nine advisors:

- `claude-mythos-5-2`, `claude-mythos-5-1`, `claude-mythos-5`
- `claude-fable-5-2`, `claude-fable-5-1`, `claude-fable-5`
- `claude-opus-5-6`, `claude-opus-5-5`, `claude-opus-5`

The attempted pairing is on the list, so the pairing is not the problem. The `claude-opus-5-6` advisor requires data retention, and the request returns a 400 when the organization doesn't meet that requirement. In that case `claude-opus-5-5` takes its place:

```json
{
  "model": "claude-fable-5",
  "tools": [
    {"type": "advisor_20260301", "name": "advisor", "model": "claude-opus-5-5"}
  ]
}
```